A translation bureau's terminology rules live in four copies: one pasted into chats by editors, one in a developer's terminal sessions, one in a backend service and one in a hosted agent. The lead developer wants a single format for all of them. Agent Skills, directories that package instructions around a `SKILL.md` file, are available across Claude's agent products, including claude.ai, Claude Code, the Claude API and Claude Managed Agents.

Delivery differs by product. claude.ai takes a zip upload, Claude Code reads local directories, the Messages API uses `container.skills` with the code execution tool, and Managed Agents uses the agent's `skills` array or a GitHub repository mounted on the session.

The Claude API details also apply on cloud platforms that offer Skills, with exceptions for sharing scope and per-platform availability. Microsoft Foundry, for example, supports Skills only on deployments hosted on Anthropic.